Adding an expiry rule of your own to a customer-held Amazon S3 bucket used for Enterprise Frontier Safeguards (EFS) on Claude Platform breaks verification, and dropping a required rule has the same result. The failure appears either at "Test setup" in the Claude Console or in a check that runs afterwards, since both read the bucket's configuration. To keep passing, leave the rule set unchanged in the Terraform resource that creates it, `aws_s3_bucket_lifecycle_configuration.retention`.